`.thinking(...)` and `.outputConfig(...)` are the two `MessageCreateParams` builder calls that together give cost-quality control in the Claude API Java SDK. The first receives a `ThinkingConfigAdaptive`, which enables adaptive thinking, the mode where Claude determines when and how much to think. The second receives an `OutputConfig` that carries the effort level. Both calls are chained on one builder, as in this request to Claude Opus 5.6:

```java
MessageCreateParams params = MessageCreateParams.builder()
    .model("claude-opus-5-6")
    .maxTokens(16000L)
    .thinking(ThinkingConfigAdaptive.builder().build())
    .outputConfig(OutputConfig.builder()
        .effort(OutputConfig.Effort.LOW)
        .build())
    .addUserMessage("Tag this support ticket by topic.")
    .build();
```